`autoModeEnabled` controls Auto mode in third-party (3P) deployments of Claude Desktop, and v2.9939.2 (2026-09-24) changed how the Code tab reads it. Unless the key is `false`, new Code tab sessions start in Auto mode where the selected model supports it. An unset key now offers Auto mode in the Code tab, which previously required `true`. Cowork and Chat were unchanged, and only `true` offers the mode in Cowork. To keep Auto mode off, set the key to `false`, or set `disableAutoMode` to `"disable"` in Claude Code's `managed-settings.json`.